Priya maintains a small collection of prompts that her web agency uses for code reviews. She wants to ship them to colleagues as a Claude Code plugin and is hunting for the file where each new slash command must be listed before it works.

No such list is needed. The plugin-features reference of the command-development skill, part of the plugin-dev plugin in the anthropics/claude-plugins-official repository, explains that Claude Code finds plugin commands on its own. Each command is a Markdown file placed in the plugin's `commands/` directory, which sits next to the `plugin.json` manifest at the top of the plugin folder.

Claude Code scans that directory when the plugin loads, so there is no manual registration step. Priya saves her files as `plugin-name/commands/foo.md` and `plugin-name/commands/bar.md`, and both are discovered at plugin load time.